**Q: Our test matrix runs one payload against several Claude models. It passes on Claude Haiku 4.5 but gets HTTP 400 on anything 4.7 or newer. SDK bug?**

```json
"thinking": {"type": "enabled", "budget_tokens": 10000}
```

The SDK is fine, and the 400 is expected. That payload turns on extended thinking, the legacy mode in which a Messages API request carries a fixed token budget for reasoning. Claude 4.7 and later models don't support it, so they reject any request that uses it. Claude Haiku 4.5 still accepts it, which explains the passing test.

Extended thinking is deprecated, and adaptive thinking is its recommended replacement. For the newer models, drop `budget_tokens`, change the `thinking` type to `"adaptive"`, and choose an effort level.